**Why an MCP server cannot tell which tasks share a caller**

An unguessable task ID lets a Model Context Protocol server recognize one handle at a time, but two unrelated handles cannot be reliably traced to a single caller unless the server keeps additional state. Sessions used to offer a possible binding, and SEP-2567 takes them out of the protocol. From these two points SEP-2663, the Tasks Extension proposal created on 2026-04-27, concludes that scoping for the `tasks/list` method cannot be defined.